Months after consolidating their agents, a platform engineer named Hana finds that each domain team has added skills to the main loop. She wonders which ones are actually being used and which are expensive to keep around.

The single-agent-loop skill in Anthropic's single-agent-loop-kit repository names a command that answers both questions:

```
/skill-doctor
```

According to the skill, `/skill-doctor` shows what each skill costs and how often it is used. Seeing the two figures per skill gives Hana evidence to bring to the teams. In the ownership model that the kit's README describes, one small team owns the system prompt and the shared eval, while each domain team owns its skills. Writing and auditing skills is a separate job, which the skill assigns to the `/skill-creator` plugin.